You created the agent, or you administer the server, and you want to pause the agent as yourself instead of with the server API key. A self-hosted Claude Managed Agents server with single sign-on allows that for those two identities. Prepare the shell by removing the key variable and setting the token variable:

```bash
unset ANTHROPIC_API_KEY
export ANTHROPIC_AUTH_TOKEN="your-token"
```

Drop `x-api-key` from the `POST` to `/v1/agents/{agent_id}/pause` and from the requests that follow it. The header that takes its place is `Authorization: Bearer $ANTHROPIC_AUTH_TOKEN`.